**Front-end note: what a chat window should show while Claude compacts**

Our chat interface streams ordinary replies word by word. On-demand compaction, the Claude API beta (`compact-2026-09-04`) in which our backend asks for a summary of the conversation, needs different handling in the UI.

**No typing animation.** Even with streaming on, the summary is delivered in one piece. The stream contains a single `content_block_start` event that already holds the complete block, and then `content_block_stop`. There are no `content_block_delta` events to render. `ping` events may come before those two or between them, and the window should not treat one as content. A neutral "condensing the conversation" indicator is enough until the block lands.

**No assistant bubble.** The response consists of one block of type `compaction`, with stop reason `"compaction"`. It includes no reply and no thinking, so nothing belongs in the message list as an answer from Claude.

**An optional read-only panel.** The block has this shape:

```json
{
  "type": "compaction",
  "content": "Summary of the conversation: ...",
  "signature": "EuYBCkQY..."
}
```

Since `content` is human-readable text, we can display it under a "Conversation summary" heading. The panel must not offer editing that flows back into the stored block. The `signature` accompanies the summary, and later requests have to send the block exactly as it arrived, so the UI renders from a copy and the backend keeps the original untouched.